Some MCP tools modify their environment in such a way that a second or third call with identical arguments adds no further effect. The Model Context Protocol specification (2026-07-28) offers a tool annotation for that behavior. It counts only for tools with `readOnlyHint` equal to `false`, and leaving it out means `false`. The annotation is `idempotentHint` in `ToolAnnotations`, set to `true`; clients get it as a hint, which may be unfaithful to what the tool does.

```ts
idempotentHint?: boolean;
```